**Q: I run my sessions through `claude remote-control`, and I put `agentPushNotifEnabled` in settings.json. I assumed that was enough to control phone pushes, but it has no effect. Why?**

Sessions running under a `claude remote-control` server don't follow the `agentPushNotifEnabled` key. They follow the push notification value saved to your account.

To change the account value, open a Claude Code session in your terminal, run `/config`, and turn **Push when Claude decides** on or off. The toggle might already display the value you want. In that case, change it and then change it back, so that Claude Code saves that value to your account. The row appears only with feature-flag fetching on, and notifications also need the mobile push notification setup steps completed.